After a failed rollout of Model Context Protocol (MCP) servers to several business units, a DevOps engineer at a construction group has a clear write-up of what went wrong. He has been holding it in a private file, waiting for a live call where he can present it.

There is no need to wait. The MCP Enterprise Interest Group (Enterprise IG) takes problem statements and use cases asynchronously, through GitHub Discussions or Discord threads, and reviews them during its monthly meetings. The group's Discord channel is #enterprise-ig.

He can post the write-up now in either place so that it is available for review at a monthly Working Session. The group documents production failure scenarios in anonymized form, and its discussions stay vendor-neutral, so the text should describe the protocol-level gap without promoting a particular product.